Wages rose at a fabrication shop, and the owner wants quotes to use the new hourly figure without sitting through the whole interview again.

In the Claude for Manufacturing plugin, the `onboarding` skill treats "update our labour rate," "change our margin" or "our burden went up" as a narrow request. It re-runs Step 10, which captures commercial rates, for the named rates only, and none of Steps 1 to 9. Claude shows each rate's current state against the proposed value in the draft's internal rates section, and after a yes writes only the `### Commercial rates` section.

One case cannot be handled in chat. If the rate is set in the environment, through an `MFG_*` variable, Claude is to say by name that it is set in the environment and that the variable is where it changes.